**Editing captions before they reach HubSpot**

"Jun 4 caption — add the price at the end. 'USD 88, link below.'" is the single edit a boutique owner requests in an example from Anthropic's small-business plugin. The request comes after Claude has written separate captions for an Instagram feed post, a Facebook feed post and an Instagram story, all following the brand voice given in the brief. Owner review of this kind, ending in approval or edits, happens ahead of HubSpot staging and forms Stage 3 of the canva-creator skill's worked example.